**Q: How should I test my Zoom app's sign-in and authorization before submitting it to the Marketplace?**

The Marketplace Publishing & ISV Guide in the partner-built Zoom plugin (Anthropic's knowledge-work-plugins GitHub repository) tests the OAuth flow in five steps: generate the auth URL, complete OAuth manually in a browser, verify token storage, test API calls, and test webhook handling by simulating a `meeting.started` event. The API test calls `getUsers()` on `ZoomAPIClient`, the guide's class for making calls for one customer account.

```javascript
async function testOAuthFlow() {
  // 1. Generate auth URL
  const authUrl = generateAuthUrl();
  console.log('Auth URL:', authUrl);
  
  // 2. Complete OAuth manually in browser
  // 3. Verify token storage
  
  // 4. Test API calls
  const client = new ZoomAPIClient(testAccountId);
  const users = await client.getUsers();
  console.log('Users:', users);
  
  // 5. Test webhook handling
  await simulateWebhook('meeting.started', testPayload);
}
```